**Why Claude Code may skip your Google Cloud refresh command**

Two situations make Claude Code hold back a configured credential refresh command on Google Cloud's Agent Platform, formerly Vertex AI. In the first, its test request for an access token succeeds, showing that the existing GCP credentials are still valid. In the second, that test takes longer than five seconds to finish; the command is then deferred until a request actually fails with a credential error. Both rules apply to the command stored in the `gcpAuthRefresh` setting.